**Twenty per list, not twenty in total**

An agent in the Claude Managed Agents beta can name up to 20 agents to delegate to and, counted separately, up to 20 for its dynamic workflows to use. Existing agents are referenced as `{"type": "agent", "id": "agent_01Lm4cV8yQ2tNs7XbKdR5h"}`. The agent may also include itself with `{"type": "self"}`, which is later shown as its own `id` and `version`. What it can't include is a different agent whose `multiagent` is set. The two lists are `subagents.predefined_agents` and `workflows.predefined_agents`, both in a `multiagent` block of type `multiagent_20261001`, which Amazon Bedrock doesn't support.